**Questions and Answers: iManage Work Connector for MCP**

*Do documents have to leave iManage in bulk for Claude to use the connector?*

Not according to the iManage Work listing in the Claude marketplace. It says that the iManage Work Connector for MCP lets an organization "keep documents in iManage without bulk exports or replication."

*What does the connector replace?*

Custom integrations. The listing presents MCP as the one open protocol that stands in for them.

*How is Claude's access to iManage content described?*

The listing uses two terms, "permission-bound" and "auditable." It says the connector ensures access of this kind as an organization's AI strategy evolves.

*Which tools relate to documents?*

Five tools carry the word in their names. They are `download_document`, `get_document_profile`, `get_document_versions`, `get_recent_documents` and `get_rows_from_csv_document`. The last of these is the only tool name that mentions a file format, CSV.

*Which tools relate to workspaces?*

There are four: `get_recent_workspaces`, `get_workspace_profile`, `get_workspace_templates` and `search_workspaces`.

*Is `search_workspaces` the only tool with "search" in its name?*

No. The connector also has a separate tool named simply `search`.